**Trying out a freshly built MCP server in an existing host**

Testing a new Model Context Protocol (MCP) server from an existing host application follows a short sequence. Start with a current copy of the app, either by downloading it from https://claude.ai/download or by updating the one already installed. Add the server to `claude_desktop_config.json`, and finish by saving the file and restarting the app. The host in this workflow is Claude for Desktop, which the MCP weather server tutorial uses for simplicity, although servers can connect to any client.